The equity-research earnings command in Anthropic's anthropics/financial-services repository begins by telling Claude to parse the user's input for two items: a company name or ticker, and a quarter such as Q3 2024 or Q2 FY25. When these are not provided, Claude is instructed to ask "What company's earnings would you like to analyze?" and "Which quarter? (e.g., Q3 2024)".